**What leaves the device during an image search with Brave**

When Claude searches for images in Claude Desktop on third-party (3P), the inference provider gets only text in the conversation: the terms searched and the titles of the images. The pictures never become part of that conversation. The Brave key travels with the search request only and is left off when the app downloads the small image copies. The search request goes to `api.search.brave.com`, and the image downloads come from `imgs.search.brave.com`. This applies to version 20.10192.0 or later with the built-in `websearch` server set to `brave`.